`sandbox_egress_restricted` is an error code that the Claude Admin API's Archive Tunnel endpoint (`POST /v1/organizations/tunnels/{tunnel_id}/archive`, beta and deprecated) can return. It comes with HTTP status 403, and the code appears in the response body as the value of `error.details.error_code`. This is not the only possible failure, because the endpoint can also return the general HTTP errors that apply to any method.